A climbing-guidebook site copies its settings from a newer pipeline, where one reply may run to 100K tokens, and points them at Claude Haiku 4.5. The developer assumes that every Claude model with thinking has the same room to write.

Two models have half the room. Claude Haiku 4.5 and Claude Opus 4.5 top out at 64K output tokens, while the other thinking models, such as Claude Haiku 5.5 and Claude Opus 4.6, reach 128K. The `max_tokens` field covers thinking and text together, so reasoning comes out of that same 64K.

Batches offer no way around it. Extended output, the beta that raises the ceiling in batch processing, is not available for Claude Haiku 4.5 or Claude Opus 4.5. For a 100K-token guide in one reply, the developer needs a 128K model such as Claude Haiku 5.5.